**Q: In the Claude Cookbook's cost optimization example, what setup are the savings measured against?**

Against a deliberately unoptimized baseline agent. In "Cost Optimization on the Claude API" (Claude Cookbook, August 9, 2026), that agent adjudicates insurance claims using Opus at `effort=high`, with a full tool loop, no prompt caching and no context management. The guide asks you to treat it as an agent you inherited in that state. Opus at high effort was expected to classify all ten eval claims correctly, with headroom for harder problems. The guide's recorded run scored 10/10 at about $0.29 per task, which became the reference point for later cost reductions. Outputs are nondeterministic, so a rerun can produce a different pass rate and cost.